The built-in copy of `sec-default`, Claude Code's security mod for organizations, has nine hooks that read as absent at first: those on `tool.call`, `tool.run`, `agent.call`, `prompt.submit`, `fs.write`, `fs.stat`, `fs.list`, `process.run` and `process.spawn`. They stay that way until a module in the `user` tier loads, the tier where plugins a person installs sit. From that point on, each of those events runs its chain of hooks.